`permission_error` with HTTP status 403 is what the Claude Messages API returns when IP allowlisting (beta) is on and a request arrives from an address outside the organization's list of trusted IP ranges. The message reads:

```text
Your IP address isn't in this organization's allowed range.
```

The cause is where the request came from. The identical wording appears in Claude Code, as a 403 API error, for users whom a Claude Enterprise organization's IP allowlist blocks.